**`Drain` in Go, `drain` in Python and TypeScript**

`Drain` (Go) or `drain` (Python and TypeScript) selects how the work poller treats an empty queue in a self-hosted Claude Managed Agents environment (beta). With it enabled, polling stops once no items remain, and the poller does not wait for new work. The poller is the SDK helper that hands your code each claimed session: `work.poller()` in Python, `new WorkPoller()` in TypeScript and `environments.NewWorkPoller()` in Go.